**Q: Something puzzles me. Claude thinks before it calls my tool, but after I return the result it goes straight to an answer with no new thinking. Did I break something?**

Probably not, because that is the expected pattern in the Claude API when interleaved thinking is not enabled. Once tool results are passed back, Claude responds with text only and does no more thinking until the next `user` message arrives.

The exception is interleaved thinking, which lets Claude think between tool calls, including after a result comes in. Requests that use adaptive thinking get it automatically, while with manual extended thinking support depends on the model. If you want reasoning over tool results, interleaved thinking is the feature to look at.